**Questions and answers on Claude Code hooks**

*Where does Anthropic explain hook configuration?*
In "Claude Code power user customization: How to configure hooks", dated December 11, 2025. It is aimed at developers already familiar with Claude Code basics and sets out the hook types, when each is useful, how to configure them and how to debug them.

*What counts as a hook?*
Any custom shell command the user creates to run automatically when a chosen event happens in a Claude Code session, for instance when Claude is about to write a file or when a prompt is submitted. Hooks can intercept actions, inject agent context, automate approvals or block operations.

*How many hook events does the article list?*
Eight, covering a session from startup through tool execution to completion: SessionStart, UserPromptSubmit, PreToolUse, PermissionRequest, PostToolUse, PreCompact, SubagentStop and Stop.

*Why is there a hook for compaction?*
Compaction frees up space by summarizing older parts of the conversation, and some details are lost in the process. PreCompact fires before that happens, so a script can back up the full transcript, extract and save important decisions or code snippets, or log session milestones for later review.

*Can PreCompact tell automatic compaction from compaction the user starts?*
Yes. Its matcher can be `"auto"` or `"manual"`. This example backs up the transcript before automatic compaction:

```json
{
  "hooks": {
    "PreCompact": [
      {
        "matcher": "auto",
        "hooks": [
          {
            "type": "command",
            "command": "/path/to/backup-transcript.sh"
          }
        ]
      }
    ]
  }
}
```